Before shipping a model upgrade in a writing product, reread some long-form output with the brand voice in mind. Any new model might change prose style, so style prompts that a specific voice depends on deserve another evaluation. The baseline to check them against on Claude Opus 4.8 is a tendency toward direct, opinionated writing, where emoji appear sparingly and phrasing that opens by validating the reader is kept to a minimum.